**What happens to edited conversations if nothing is configured**

Out of the box, Claude Fable 5.2 rejects a request with a 400 error when thinking blocks come back after `system`, `tools` or earlier messages were changed. That outcome corresponds to `"error"`, the default of `prefix_mismatch_behavior`, and it suits production code where a mismatch can only mean a bug. A team that is still repairing such edits can switch to `"drop_block"` for the interim, with the `thinking-binding-controls-2026-08-01` beta header. The trade-off is that dropped thinking blocks can increase output tokens, so it shouldn't stay on long term.